With `input_examples`, an optional field on a Claude API tool definition, a developer supplies concrete valid inputs that show Claude how to use the tool more effectively. The field is particularly useful for complex tools with any of three traits: the input contains nested objects, some parameters are optional, or values are sensitive to format. A `get_weather` tool with an optional `unit` parameter fits the second trait. Each example has to be valid against the tool's `input_schema`.